**My form's fields are all called things like Text1 and Field_7. Is the file broken?**

Probably not. According to the `/pdf-viewer:fill-form` command in Anthropic's PDF Viewer plugin, many real-world PDFs have fields with machine names such as `Text1` or `Field_7`, and some fields have no name at all. The label a person reads, like "Date of Birth" or "SSN", is printed next to the field on the rendered page. It is not stored in the field's metadata, so a tool that only reads metadata sees the cryptic name. The command deals with this by having Claude take a screenshot with `get_screenshot`, match each field to its printed label, and then fill it by name.